**I keep pasting giant base64 blobs into YAML for the `ant` CLI. Surely there's a nicer way?** *I only want to try a few local JPEGs against Claude from my terminal.*

Give the CLI the file path with an `@` in front of it. That prefix auto-encodes binary files as base64, so no manual encoding is needed. Put the prefixed path in the `data` field of the image's `base64` source:

```bash
ant messages create <<'YAML'
model: claude-opus-5-6
max_tokens: 1024
messages:
  - role: user
    content:
      - type: image
        source:
          type: base64
          media_type: image/jpeg
          data: "@./vision-example.jpg"
      - type: text
        text: What is in the above image?
YAML
```

The source still declares `type: base64` and a `media_type`. Swap in your own path to send a different file to Claude Opus 5.6.